**Welcome note for the new maintainer of our ticketing MCP server**

You're inheriting a Model Context Protocol (MCP) server that exposes our ticket search as a tool for Claude. Its OpenTelemetry spans appear beneath the spans that the Claude API emits, and this note explains how.

When the Claude API calls us, it places a W3C `traceparent`, the identifier that links spans into one trace, in `params._meta` of requests such as `tools/call`. Abridged, with a placeholder value:

```json
{
  "method": "tools/call",
  "params": {
    "_meta": { "traceparent": "<W3C traceparent value>" }
  }
}
```

In a `tools/call` request, that value references the API's MCP client span. We use it as the parent of our own spans.

Expect the field to be absent sometimes. The API includes it when the request to Claude carried a `traceparent` header, or when a destination (an OTLP endpoint registered to receive API spans) receives that request's spans.

A value with the sampled flag off is normal as well. If the caller's header had the flag off, the API forwards the `traceparent` anyway and leaves the flag as it was. We read it to decide whether to record our spans.

Both of our callers are supported: the support bot reaches us through the Messages API's MCP connector, and the triage agent through the Managed Agents MCP connector. A model upgrade on either side won't remove API tracing, because it's available with all models for the Messages API and Managed Agents. That holds on the Claude API, Claude Platform on AWS, and Claude Models on Google Cloud (Anthropic managed).